**Event-to-action table for operators of the Claude Enterprise MCP tunnel stack**

Some maintenance on the MCP tunnel stack is triggered by events and applies only to certain deployments. Find the event, check the condition, and do the work.

| Event | Applies if | Action |
| --- | --- | --- |
| An upgrade is coming | You use a private registry | Copy the new images first |
| An upgrade is coming | You built images for a forward proxy | Build on the new release and pin the digests |
| The forward proxy's CA is about to change | You built images for a forward proxy | Put the old and new certificates in `forward-proxy-ca.crt`, then build, pin, and apply |
| The forward proxy's CA has changed | Same | Keep only the new certificate, then build, pin, and apply again |
| New CA of your own | Argo CD with your own CA | One full sync with `setup.skip: false` |
| New cluster | Same | Same |
| The Secret that the setup component created is lost | Same | Same |
| New tunnel ID or domain | Same | Same |

Four notes complete the table.

An upgrade leaves pinned digests as they were, which is why the forward proxy build has to come first.

`forward-proxy-ca.crt` contains two CAs only in the stretch that begins ahead of the CA switch and ends with the second build.

For the Argo CD rows, the resting value is `setup.skip: true`, which stops the setup component from running at a full sync. You set it in the chart values after the first sync and sync once more. Restore it after every `false` sync.

Two of those rows name a particular sync. A new CA uses the one in the procedure for replacing your own CA, and a new ID or domain uses the one that corrects a wrong MCP tunnel domain or ID.